Attendee confirmations for a New York event climbed from maybe 105 to more than 400 in a single day, by Joe Tustin's account in Anthropic's customer story on Claude at Cyera. The jump followed a Salesforce query spanning the whole tri-state area, which yielded 3,500 people matching the demographic being pursued. Each salesperson then received their own list from Cyera's marketing leadership, who had run the query.